# Worked example: stepping, finishing and compacting by hand in Ruby

Both snippets assume `runner` came from `client.beta.messages.tool_runner` in the Anthropic Ruby SDK (beta), with `model: "claude-sonnet-5-6"`.

## Part 1: one manual step, then the rest

```ruby
first_msg = runner.next_message
runner.feed_messages({role: :user, content: "Be more confident"})
all_messages = runner.run_until_finished
```

The first line fetches a single message, the second injects guidance, and `#run_until_finished` lets the conversation complete and returns all the messages together.

## Part 2: compacting after the final message

This part needs `betas: ["compact-2026-09-04"]` on the runner. Compaction replaces the messages with a summary. `#next_message` only returns the last message once the run has finished, so compacting after that message needs a scheduling call and one further step:

```ruby
runner.compact_before_next_turn
message = runner.next_message
puts message.content.first.content
```

The printed text is the summary. This message has `stop_reason: :compaction`. Its top-level `usage.input_tokens` and `usage.output_tokens` read 0, and the cost of the compaction appears in `usage.iterations`.

Position in the run changes the outcome. Scheduled on the last turn, the compaction runs and the runner stops. Scheduled before any request has gone out, it becomes the first request, unless a turn is paused.

## What the compaction request omits

If the runner was created with `stop_sequences`, `context_management`, a forcing `tool_choice` (`any` or `tool`) or an output format, none of these go out with the compaction request, because the API doesn't accept them together with `compaction`. The output format means `output_config[:format]` (including in each `fallbacks` entry) or the deprecated `output_format`. Later requests carry them again.